Three calls waiting for permission in a Claude Managed Agents session need three answers. Say the stream delivers one `agent.tool_use`, one `agent.mcp_tool_use` and one `agent.custom_tool_use`, all with `evaluated_permission === 'ask'`. The client may allow some and deny others, and it counts its responses against the events: one `user.tool_confirmation` per tool-use event marked `ask`, each with `tool_use_id` set to that event's own `event.id`.